A landscaper's Evernote account grew without a plan. Client notes sit in the wrong notebooks, one tag is misspelled, another belongs under a broader tag, and a new commercial side of the business has no home yet. He wants help cleaning up without dragging items around one at a time all evening.

Keeping an account organized is one of the key features of the Evernote MCP server, which connects Evernote to AI tools and is listed in the Claude marketplace. According to the listing, it can move notes between notebooks and add and remove tags. It can rename tags, which fixes the misspelling, and re-parent them, which means placing a tag under a different parent tag. It can also create notebooks and Spaces as work grows, which gives the commercial jobs a place of their own. Tools in its list include `move_notes`, `edit_tag`, `create_notebook` and `create_space`.